**Q: MCP's SEP-3398 shows as Accepted. What does it take to become Final?**

SEP-3398, the Model Context Protocol release-cycle proposal accepted 2026-10-14, is a Process SEP, so its implementation is documentation and operational setup. Four pieces of work are required before Final status:

1. Update SEP guidelines and Working Group guidance on sponsorship, upstream submission, review scheduling, voting and transition handling.
2. Publish release-cycle documentation and the first calendar, with exact UTC deadlines and review meetings.
3. Set up the public SEP review queue at voting.modelcontextprotocol.io/p/seps, publish the SDK readiness summary, assign their maintainers and record the initial release-manager appointments.
4. Publish a release checklist covering freeze scope, emergency approvals, SDK milestones, publication and handoff.